An architect wants to choose drawings from her hard drive by clicking through folders inside the chat, instead of typing long file paths. Her firm's developer worries that clickable panels only work for servers hosted online, while this one has to run on her machine.

The worry is unfounded. According to the build-mcpb skill in the mcp-server-dev plugin, MCPB servers (local MCP servers packaged with their runtime) can serve UI resources exactly as remote MCP apps do. The widget mechanism is transport-agnostic, so it doesn't depend on how messages reach the server. The skill's examples are a local file picker that browses the actual disk and a dialog that controls a native app.

For the how-to, the developer turns to the `build-mcp-app` skill in the same plugin, which covers widget authoring. Widgets work the same way for MCPB; the only difference is where the server runs.